A legal operations manager at an architecture firm typed two newly approved AI uses straight into the team's running list, with no formal assessment behind them. She wonders whether the next policy check will overlook them.

The policy-monitor skill of the ai-governance-legal plugin, published in the GitHub repository anthropics/claude-for-legal, has an instruction for this case. The list is the use case registry, which holds approved, conditional and never use cases under `## Use case registry` in the plugin's CLAUDE.md. If new entries were added to the registry since the last sweep directly, not through an AI Impact Assessment, the skill tells Claude to check whether the AI policy reflects those approved categories.

She runs the sweep with no argument:

```
/ai-governance-legal:policy-monitor
```

Registry updates are one of four output types that the sweep reads, alongside AI Impact Assessments, triage results and vendor AI reviews.